**Setting up client authentication for a Claude Platform OAuth app**

Claude Platform OAuth is in beta. These steps cover how a back end proves to `auth.claude.com` which app it represents when it uses client assertions.

1. **Have an OAuth app.** This is the registration in your Claude organization that identifies your product to `auth.claude.com`. Along with a name, logo, homepage, and redirect URIs, it has the client ID that you send as `client_id`.
2. **Run an identity provider.** It is a service in your own infrastructure with two jobs: signing short-lived JWTs for your back end, and publishing its public keys as a JSON Web Key Set (JWKS). Anthropic never fills this role.
3. **Register the provider.** Workload Identity Federation, a Claude Console feature, is where your organization does this. Registration is what makes Anthropic accept JWTs signed with your keys.
4. **Obtain a client assertion.** This is the short-lived JWT that authenticates your OAuth app. The identity provider signs it, and your back end sends it.
5. **Send it in the request body.** JWT client authentication (RFC 7523) applies at the pushed authorization request (PAR), token, and revocation endpoints. Each `POST` includes these parameters:

| Parameter | Value |
| --- | --- |
| `client_id` | Your OAuth app's client ID |
| `client_assertion_type` | `urn:ietf:params:oauth:client-assertion-type:jwt-bearer` |
| `client_assertion` | The JWT from your identity provider |

The body can be JSON or form-encoded, with a matching `Content-Type` header. Credentials placed in a URL query string are rejected. A confidential client may send `client_secret` in place of the two assertion parameters.